Half the code in a spreadsheet-repair startup's repository has nothing to do with spreadsheets. It isolates the place where Claude's commands run, wires up tools, keeps the loop going and pushes progress messages to the browser. The founders would prefer that someone else ran that layer.

Claude Managed Agents covers it. Launched in beta on April 8, 2026, it was a fully managed agent harness, meaning the machinery around the model that lets Claude run as an autonomous agent. It came with secure sandboxing, built-in tools and server-sent event streaming.

Those pieces map onto the startup's home-made parts: the sandbox replaces the isolation code, the built-in tools replace the wiring, and the event stream can feed the progress display. Developers created agents, configured containers and ran sessions through the API, with the `managed-agents-2026-04-01` beta header on all endpoints.